Moving the Agent Battle workshop's bot to a newer Minecraft release is usually a two-part change, since mineflayer generally has to be upgraded along with the game. The pairing in the anthropics/cwc-workshops repository is mineflayer 4.20.x with Minecraft 1.20.4, the version that this mineflayer line supports cleanly. The place where 1.20.4 is pinned is the bot server's launch script, `server.sh`.